To learn everything an MCP server can do, the MCP client puts a question to it that amounts to "what tools do you provide?" and gets back a full list of the functionality on offer. In the Model Context Protocol (MCP), the question travels from client to server as a ListToolsRequest. The reply carrying the whole list travels back from server to client as a ListToolsResult.